A reviewer at a company that makes a furniture-assembly chat helper is reading a small patch. It makes Claude Opus 5.5 write its step-by-step instructions more quickly on the Claude API, and the change form has a routine field for the data handling status of any feature being switched on.

The patch enables fast mode, which raises output tokens per second by up to 2.5x at premium pricing. For the form, fast mode is eligible for zero data retention (ZDR) and also eligible for HIPAA readiness. The ZDR entry carries a condition, because restrictions apply to Covered Models. This data handling covers one endpoint, `/v1/messages` with `speed: "fast"`, which is what the patch calls through the Python SDK:

```python
client = anthropic.Anthropic()

response = client.messages.create(
    model="claude-opus-5-5",
    max_tokens=4096,
    speed="fast",
    messages=[{"role": "user", "content": "Explain how to attach the bookshelf's back panel"}],
)
```